**Does Anthropic's small business work reach founders outside the US, or people starting social ventures?**

Two partnerships Anthropic announced with its fall Claude for Small Business release address those groups. Globally, Anthropic said it is a founding partner of IncuVersity, a new program from The DO that aims to help 20,000 early-career entrepreneurs build businesses with Claude over the coming years. The 20,000 figure is the program's goal. Anthropic also said it is partnering with Echoing Green, an organization that backs early-stage social entrepreneurs around the world, as Echoing Green incorporates Claude into its new AI-focused programming.